**`project_id` and `workspace_id` on an `anthropicGoogleCloud` upstream**

`project_id` and `workspace_id` are both required when a Claude apps gateway upstream (an inference destination in `gateway.yaml`) uses the `anthropicGoogleCloud` provider for Claude Models on Google Cloud (Anthropic managed). `project_id` is the ID of the Google Cloud project where you set up the service. `workspace_id` is the ID beginning with `wrkspc_`, which you can find in the Claude Console. The provider needs Claude Code v2.1.307 or later on the gateway replicas.

```yaml
upstreams:
  - provider: anthropicGoogleCloud
    project_id: example-prod
    workspace_id: wrkspc_01ABCDEFGHIJKLMN
    auth: {}
```